Before approving a new tool, the operations director at an advisory firm asks a practical question. His advisors each see different clients in the firm's portfolio system. If they start asking an AI assistant about portfolios, will one advisor be able to pull up another's clients?

The Addepar MCP listing on the Claude marketplace addresses this with what it calls permission-aware access. In its words, "Permission aware access helps limit the information retrieved to what each user is authorized to see." The claim is Addepar's listing's, and it says the access "helps limit" retrieval. Each advisor connects by authenticating with their Addepar account, and what Claude retrieves through the connector is meant to follow that user's authorization.